A recruiting agency keeps its client deals in Pipedrive, while its sister company tracks them in Salesforce. Helen Lin, who supports both teams, needs to know which systems of customer records Anthropic's sales plugin comes ready for.

In the CRM category, whose shared placeholder is `~~CRM`, the plugin includes servers for four products: HubSpot, Salesforce, Close and Monday. Salesforce carries a condition. It needs setup at the organization level, where an admin enables the connector in Claude before anyone can sign in.

Pipedrive is not an included server. It is listed as another option, together with Attio, Zoho CRM and Copper. Because the plugin's skills refer to the CRM category and not to one product, any MCP server in that category works, so Helen can connect one for Pipedrive and arrange the admin setup for Salesforce.